# What a federation rule does in the Claude API

Workload identity federation (WIF) connects identities from outside Anthropic to an Anthropic organization. In the Claude API, the unit that expresses this connection is the `FederationRule` object: an authorization rule that binds an external OIDC identity to Anthropic. The rule does two things in order. It evaluates its match conditions, and it then mints an OAuth access token for the resolved target.

## Match conditions

The conditions live in the rule's `match` object. When a rule is read through the Get Federation Rule endpoint, `match` has four fields, shown here with placeholder values:

```json
"match": {
  "audience": "audience",
  "claims": {
    "foo": "string"
  },
  "condition": "condition",
  "subject_prefix": "subject_prefix"
}
```

`claims` is a map whose values are strings, and it sits beside `audience`, `condition` and `subject_prefix`.

## One token, one workspace

Every token that a rule mints is scoped to a single workspace, and that workspace must be one where the rule is enabled. A rule can be enabled for several workspaces, but the token still covers only one of them. In that case the caller picks the workspace at exchange time.

## Membership of the target

How the rule was enabled decides whether membership is checked. If the rule is enabled through `workspace_ids` or `applies_to_all_workspaces`, the target service account has to belong to the workspace that the token is scoped to. A service account is implicitly a member of the default workspace. Rules that carry only the legacy `workspace_id` binding are the exception, because they do not enforce this requirement.